A fishing-charter booking site written in PHP has a hand-built loop that attaches a beta header, reads a cursor and fetches the next batch of Claude spending rows. Most of that code can go.

The Anthropic SDKs expose the beta Usage and Cost Analytics API under the organization's `.analytics.usage` and `.analytics.cost` accessors, and they, like the `ant` CLI, add `anthropic-beta: analytics-usage-cost-2026-08-24` and retrieve later pages automatically. PHP code iterates with `pagingEachItem()`; the Ruby equivalent is `auto_paging_each`.

One failure still needs handling. If the data refreshes while the iterator is partway through, its cursor expires and the call fails with HTTP 410. The read can't resume from that point. The developer catches the 410, discards the rows collected so far and runs the query again from the first page.